**Usage credits and fast mode spend on Claude subscription plans**

Usage credits, which allow billing beyond a plan's included usage, pay for Claude Code fast mode on subscription plans. Pro, Max, and Ultra subscribers spend their own credits, and the **Usage credits** section of **Settings > Usage** on claude.ai lists the amount spent this month. Fast mode is part of that number but has no separate line. Team and Enterprise organizations cover members' fast mode from the organization's credits, and a member checks personal usage-credits spend with `/usage`.